# Product Briefing: What Users May Notice After the Move to Claude Opus 5.6

This briefing is for people who own the user experience of an application switching from Claude Opus 5.5. None of these differences produces an API error.

**A pause before the thinking summary.** An application that sets `display: "summarized"` shows a summary of the model's reasoning. Claude Opus 5.5 streams it as the reasoning happens. Claude Opus 5.6 returns it once the reasoning is over, and the rest of the response still streams. The streaming client needs a progress display for that gap and must avoid timing out.

**A different depth of thinking.** The five effort levels and the `medium` default are the same on both models, but the thinking behind each level differs. Schedule tests of several levels on real tasks, starting at `medium`.

**Tighter writing.** Claude Opus 5.6 is more concise than Claude Opus 5.5. For detailed work such as legal review it is, in rare cases, too terse, and a prompt asking for full detail addresses that.

**More reading.** Given search or document tools, Claude Opus 5.6 might read more than Claude Opus 5.5, sometimes beyond what the task needs. If that raises costs, prompt it to keep its research focused.

**Action before explanation.** In agentic coding, Claude Opus 5.6 might begin calling tools before saying what it intends. Where users need the plan first, ask for progress updates.

The last three items are fixed with prompts. Release those prompts in new conversations, because changing the system prompt ahead of an existing thinking block edits earlier turns, which by default returns a 400 error on Claude Opus 5.6 Messages API requests.